Measuring whether a prompt for Claude is getting better requires test cases that reflect real-world scenarios, a way to score outputs by consistent criteria, and a means of following improvement from one iteration to the next. Claude Academy's course Claude with Google Cloud's Vertex AI names these three needs dataset generation, automated scoring and performance tracking. Together they form the evaluation framework used in prompt engineering.